To view the trace of a Claude Managed Agents session, build a link from two values: the workspace of the API key and the session's ID (`session.ID` in the C# SDK). Keys in the Default workspace use the word `default` for the first value, and keys in any other workspace use that workspace's ID in its place. For the Default workspace, the resulting URL is `https://platform.claude.com/workspaces/default/agents/sessions/{session.ID}`.